**A countdown that breaks caching**

An inventory reconciliation agent on the Claude API makes dozens of requests per job. Its developer gives the model a token allowance and, trying to be precise, adjusts that allowance partway through each job as tokens are used. Cache reads drop after each adjustment and costs climb.

The allowance is a task budget, which the model sees and paces itself against. Task budgets are in beta, have a streaming requirement and are not available on every current Claude model. Changing a task budget mid-task invalidates the prompt cache, the mechanism that reuses an unchanged request prefix to lower spend.

The remedy is to set the budget once, on the first request, and not change it during the task. A good initial value comes from the 99th percentile of per-task token spend measured without a budget. Experiments with larger or smaller values belong on separate tasks, each with its own fixed budget.